"How close has our past Claude usage come to our limits?" and "Does each workspace have the overrides our automation intended?" are both questions that code can answer. The first needs historical usage from the Usage and Cost Analytics API placed beside the configured limits. The second needs the limit values stored on each workspace, checked against the values that the provisioning scripts expect. In both cases the configured limits are read from the Rate Limits API, whose endpoints sit in the Claude Admin API.